A CFO delegating a wallet import wants one last look at the totals before anything is written to Tres Finance, broken down by network rather than row by row.

Step OC-6 of the tres-wallets-upload skill, part of the TRES Finance plugin for Claude Code, provides that checkpoint. When Claude receives the message `TRES_WALLET_UPLOAD_CONFIRMED:`, it parses the JSON payload and presents a plain-text summary such as:

```
About to upload N wallets to Tres Finance:
- 3 ETHEREUM wallets
- 2 SOLANA wallets
- 1 TEZOS wallet (will update existing)

Shall I proceed?
```

Despite the word "confirmed" in that message, the upload does not start yet. The skill tells Claude to wait for explicit user confirmation, such as "yes", "confirm" or "go ahead", and only then to move on to the batch upload.